**Is Notability Learn already an agent that picks what a student should study next?**

No, that is the longer-term vision of Marc Provost, Notability's Chief Product Officer, for a fully agentic version of Notability Learn, the note-taking app's Claude-powered study layer. In his words: "We want to look at notes and previous quizzes to generate the most personalized next step, whether it's a visualization to better explain a specific concept, a burst quiz to go over weaknesses, a quick two-minute explainer to review something on the go." The inputs he names are a student's notes and previous quizzes, and the output would be one tailored next step.